The word "submitted" has a defined meaning in the Anthropic Terraform project's Individual Contributor License Agreement (CLA) v2.2. It covers any electronic, verbal, or written communication sent to Anthropic, PBC or its representatives. That includes, but is not limited to, electronic mailing lists, source code control systems, and issue tracking systems managed by or on behalf of Anthropic for discussing and improving the Work, meaning the products Anthropic owns or manages. Communication that the contributor conspicuously marks or otherwise designates in writing as "Not a Contribution" is excluded.